An IT administrator at a design agency notices that Claude Code, working unattended on a teammate's laptop, repeated one of the company's block rules in a reply. He wants to know which settings Claude can see so that he can check their wording.

This is expected behavior in auto mode, the Claude Code mode in which a classifier reviews tool calls in place of routine permission prompts. Claude can read deny rules so that it can steer around blocked actions. The rules it can read include two groups:

- `autoMode.hard_deny` and `autoMode.soft_deny` entries, the prose rules for the classifier, in user settings and managed settings
- `permissions.deny` entries, the tool-pattern blocks that run before the classifier, in user, project, and managed settings

The administrator reviews those entries in each location and removes any secrets from their text, because Claude can quote a rule back in a reply.